After an odd afternoon, site reliability engineer Hana wants to know what the service behind her unattended Claude Code tasks was doing, and how it finds those tasks again once it has restarted. She has been searching her home directory for anything resembling a log.

That service is the Claude Code supervisor, which runs background sessions so that they keep working after the terminal or agent view (a research preview feature) closes. Two of its files answer her questions:

- `~/.claude/daemon.log` is the supervisor's log.
- `~/.claude/daemon/roster.json` is the list of running background sessions, which the supervisor uses to reconnect after a restart.

Both paths sit under the Claude Code config directory, so if `CLAUDE_CONFIG_DIR` is set, the supervisor uses that directory in place of `~/.claude`. For a quick check without opening files, `claude daemon status` reports whether the supervisor is reachable and how many sessions are live.